**Where a workflow's instructions go in v1**

Instructions that Claude should carry out in a GitHub workflow are set on the Claude Code GitHub Action step, and the name of the input depends on the action's version. In v1, they go in `prompt`. A workflow being upgraded from the beta may carry them under an older key, which has to be swapped for `prompt` as part of the upgrade. That older key is `direct_prompt`.

```yaml
- uses: anthropics/claude-code-action@v1
  with:
    prompt: "Fix the bug described in this issue"
```